**I've written plenty of systemd units. What sandboxing does the example Claude Code runner unit apply, and is the stop timeout fixed?**

The example `claude-runner.service` for a Claude Code self-hosted runner behind the self-hosted Agent Proxy (public beta), written for Debian or Ubuntu on x86-64, includes these lines in `[Service]`:

```ini
NoNewPrivileges=yes
CapabilityBoundingSet=
RestrictAddressFamilies=AF_UNIX AF_INET AF_INET6 AF_NETLINK
SystemCallFilter=~@keyring io_uring_setup io_uring_enter io_uring_register
SystemCallErrorNumber=EPERM
SystemCallArchitectures=native
TemporaryFileSystem=/run:ro
PrivateTmp=yes
KillMode=mixed
TimeoutStopSec=90
```

`CapabilityBoundingSet=` has no value after the equals sign. The stop timeout is yours to adjust: `TimeoutStopSec=90` is the example's value, and you should size it according to the runner's shutdown timing.